Counting documents, finding them, aggregating them, and then inserting, updating or deleting them are everyday database tasks, as is creating a new collection or index. A Claude user can carry out each of these through the MongoDB Atlas plugin, whose marketplace listing groups them under the heading of querying and managing data. Because insert, update and delete are included, the plugin changes documents in a cluster and does more than read them.